**`completionExecutor`: purpose, availability and ownership**

`completionExecutor` is a builder method in the latest version of the Anthropic Java SDK. It accepts your own executor for starting async requests, processing responses and running chained callbacks. Use it when those callbacks block, as a database query does. If what you pass is an `ExecutorService`, closing the client shuts it down, so give the client an executor that no other client and no other part of the application uses.

```java
AnthropicClientAsync client = AnthropicOkHttpClientAsync.builder()
    .fromEnv()
    .completionExecutor(Executors.newVirtualThreadPerTaskExecutor())
    .build();
```

The virtual threads in this example require Java 21 or later.